**Which linter and formatter does anthropic-sdk-python use? Is there an autofix?**

The anthropics/anthropic-sdk-python repository uses ruff for both jobs, linting and formatting its code. Two scripts in the repository cover them. To lint, run:

```sh
$ ./scripts/lint
```

The autofix you're asking about is the format script, which formats the code and fixes all ruff issues automatically:

```sh
$ ./scripts/format
```

Both commands are listed in the CONTRIBUTING.md for the Anthropic SDK for Python.